**How to run Claude Code Review on a contributor's fork**

This procedure is for maintainers of a GitHub repository where Claude Code Review, the managed review service enabled by a Claude organization, is turned on. Automatic reviews pass over pull requests from forks, as they do drafts, so a fork's pull request is reviewed only on request.

1. **Check your access.** You need write access to the base repository, the one the pull request targets. Claude checks permission with GitHub for each person who comments, and a bot's comment doesn't start a review.
2. **Confirm that the pull request is open.** Comment commands take effect only on open pull requests.
3. **Post a new top-level comment.** Keep the whole command on one line at the very start. Other text may follow:

   ```text
   @claude review
   Thanks for the patch. Running a review before I read it through.
   ```

   An inline comment on a diff line, the body of a review or an edited older comment won't work.
4. **Look for the check run.** A **Claude Code Review** check titled **Code review queued...** confirms that the request was accepted.
5. **Repeat after the contributor pushes.** On a fork, each review needs its own `@claude review` comment. Commenting `@claude review always`, the command that normally subscribes a pull request to push-triggered reviews, doesn't remove that step. The check run's **Re-run** button is no substitute either, because it works only on pull requests from a branch in the same repository.

If the findings don't match your project's priorities, change what Claude flags with the `REVIEW.md` and `CLAUDE.md` files. When the same kind of finding keeps returning, add a rule to `REVIEW.md`.